On the train home, Gabriel wants Claude Code to study his repository before changing anything. He started on his laptop at claude.ai/code and now continues on his phone, but he can't find where to control how much Claude does unprompted.

That control is the permission mode, and its location differs slightly between the two. On claude.ai/code, he clicks the **+** button in the prompt box and selects **Permission mode**. If that option isn't in the menu, he uses the mode dropdown in the prompt box.

In the Claude mobile app, he taps the **+** button in the prompt box and then the **Permission** row. When that row isn't visible, tapping the **More** row first reveals it. Gabriel then chooses Plan, the mode suited to exploring a codebase before changing it, which both cloud sessions and Remote Control sessions he started himself offer.